`Disabled in ~/.claude/settings.json but still loads` is a Claude Code message shown on a plugin's row in `claude plugin list` or in the `/plugin` panel, which you open inside a running session. It means you set the plugin to `false` in your user settings file, `~/.claude/settings.json`, but another settings source with higher precedence holds `true` for the same plugin. The text that follows the message names the winning source, for example `— project settings enable it, which overrides your user setting`.